An AWS Marketplace subscription to Claude Platform on AWS, the Anthropic-operated Claude API with AWS authentication and billing, provisions a new Anthropic organization that is tied to the subscribing AWS account. That organization is separate from any organization the customer already has with Anthropic, and credentials don't transfer from one to the other. When configuring Claude Code for this provider, take the workspace ID and the API keys from the AWS-linked organization, not from a Claude Console account that existed before the subscription.